**Surely prompt caching and tool use on the Claude API each need an extra header to switch them on?**

Anthropic's cURL examples for both features add none. They POST to `https://api.anthropic.com/v1/messages` and carry exactly the three headers that a basic message request carries:

```bash
-H "Content-Type: application/json" \
-H "x-api-key: $ANTHROPIC_API_KEY" \
-H "anthropic-version: 2026-10-21"
```

What changes is the JSON body. A tool use request includes a `tools` array describing the functions Claude may call, while a prompt caching request includes a `cache_control` marker such as `{"type": "ephemeral"}`. A curl wrapper that already sends plain messages to `claude-opus-5-6` can therefore keep its URL and headers for these requests. Export `ANTHROPIC_API_KEY` first so that the `x-api-key` header has a value.